`copyedit_section.md`, the copy-editing prompt in Anthropic's Clinical Trial Forecast skill, tells Claude to write for a reader with a pharma development or biostatistics modelling background. Standard terms of the trade need no explanation for that reader, the prompt says, and should be used. Its examples are responder difference in percentage points, non-responder imputation, estimand, co-primary, alpha allocation, attenuation, winner's curse, tetrachoric correlation, mixture prior, conditional power and Monte Carlo interval.